**Finding an organization's UUID with the Claude API**

To get the identifier of the organization behind a Claude API key, call `GET /v1/organizations/me` with that key and look for the UUID-formatted string in the reply, a value shaped like `12345678-1234-5678-1234-567812345678`. The reply is an `OrganizationInfo` object, and the field in it that carries the organization's ID is `id`.

```json
{
  "id": "12345678-1234-5678-1234-567812345678",
  "name": "Organization Name",
  "type": "organization"
}
```